A third-party platform may want to pay for some Claude-powered features itself, by product or instance, while passing other Claude API costs to its customers. That split is possible because the payer, either the platform or the end customer, is decided request by request. The per-request choice comes with linked billing, which the Claude Platform offers in beta.